**Why some ideas face a higher bar**

Harder timing and asymmetric risk are the reasons a short idea calls for greater conviction. A contrarian idea faces a different requirement: it must have a catalyst, an event to realize the value, as arriving early without one amounts to being wrong. These two cautions are the stated view of the idea-generation skill in the anthropics/financial-services repository.